# Troubleshooting: mixed-up permission fields in Python Agent SDK hooks

**Situation.** A `PermissionRequest` hook in the Python Agent SDK (`claude-agent-sdk`) was adapted from a `PreToolUse` hook and returns this:

```python
return {
    "hookSpecificOutput": {
        "hookEventName": "PermissionRequest",
        "permissionDecision": "deny",
        "additionalContext": "Not allowed here",
    }
}
```

**What is wrong.** The value under `hookSpecificOutput` belongs to `HookSpecificOutput`, a discriminated union in which `hookEventName` fixes the set of valid keys. For `"PermissionRequest"` the type is:

```python
class PermissionRequestHookSpecificOutput(TypedDict):
    hookEventName: Literal["PermissionRequest"]
    decision: dict[str, Any]
```

The return value omits `decision`, which is required and must be a dictionary. It also includes `permissionDecision` and `additionalContext`, neither of which this type defines.

**Fix one: stay on `PermissionRequest`.** This event exists so that hooks can handle permission decisions in code. Remove the two foreign keys and supply `decision`. The input, `PermissionRequestHookInput`, names the requesting tool in `tool_name` and gives its parameters in `tool_input`. It may also include `permission_suggestions`, a list of permission updates that the CLI suggests.

**Fix two: move to `PreToolUse`.** The copied keys are valid in `PreToolUseHookSpecificOutput`, where `permissionDecision` accepts `"allow"`, `"deny"`, `"ask"` or `"defer"`. Its optional companions are `permissionDecisionReason`, the dict `updatedInput` and `additionalContext`. Register the callback for `PreToolUse` and return:

```python
return {
    "hookSpecificOutput": {
        "hookEventName": "PreToolUse",
        "permissionDecision": "deny",
        "permissionDecisionReason": "Not allowed here",
    }
}
```

**Related error.** A `KeyError` on `agent_id` or `agent_type` in a `PermissionRequest` hook comes from treating optional keys as required. They are present when the hook fires inside a subagent, so read them with `.get()`.